**Q: Is it true that Anthropic data scientists built whole React apps with Claude Code even though they weren't fluent in TypeScript?**

It is true, according to Anthropic's July 24, 2025 article "How Anthropic teams use Claude Code". The data scientists used Claude Code to build entire React applications for visualizing RL (reinforcement learning) model performance. Their method was one-shot prompting in a sandbox environment: they gave a single prompt, and the tool wrote the TypeScript visualizations from scratch. Given the simplicity of the task, when the first prompt wasn't sufficient they made slight tweaks and tried again.